**Storing prompts, tasks and notes for a plugin**

A Claude Code plugin may need to keep a prompt to feed back to Claude, a description of a task, some additional instructions, or plain documentation and notes. The `plugin-settings` skill in Anthropic's plugin-dev toolkit gives all of this text the same home. While structured configuration goes in the YAML frontmatter, these items can be written below it, in the markdown body of `.claude/plugin-name.local.md`.